**Which existing workspaces can get EFS?**

*I'd rather not create more workspaces. We have one on Legacy ZDR, the Default Workspace, and one linked to a single customer. Can I just enable Enterprise Frontier Safeguards on all three the usual way?*

None of the three follows the usual procedure. A workspace on Legacy zero data retention (Legacy ZDR) can't have Enterprise Frontier Safeguards (EFS) turned on, so create a new workspace in its place. The Default Workspace is excluded from the steps for turning on EFS in an existing workspace. The workspace linked to one customer follows separate rules for linked workspaces.

For any other existing workspace, the standard steps apply: check what turning on EFS changes, get customers' user profiles approved if the workspace carries traffic, and then turn on EFS.